**Does the Product Tracking Skills workflow begin by scanning my code?**

The codebase scan is actually the second step. The Product Tracking Skills plugin in the Claude plugin marketplace starts with /product-tracking-business-case, which generates a stakeholder-ready justification. After that, /product-tracking-model-product scans the codebase and maps two things about the product: its entities and its value flows. So the lifecycle first gives you something to put in front of stakeholders and then builds a model of the product from the code. The audit of current tracking and the design of the tracking plan come after those two steps.